Shading that renders black and a layout that breaks in Google Docs are two table problems with specific causes in generated Word files. The black comes from `SOLID` shading, and the fix is `ShadingType.CLEAR`. The breakage comes from PERCENTAGE widths, and the fix is `WidthType.DXA`, applied in two places: `columnWidths` on the table and `width` on each individual cell. The columns also have to sum to the width of the whole table. Anthropic's docx skill lists these as rules for Claude when it writes tables with docx-js (the `docx` package on npm).